Claude can act as a trip planner that produces a day-by-day travel itinerary meant to be consulted during the trip itself. The plan is formatted for reading on a phone, schedules activities with realistic timing, gives navigation tips, and lists addresses in a form that map apps accept. It also names alternatives for moments when a first-choice restaurant or venue turns out to be full. Claude Academy classifies this use case as a personal task in Claude that takes about 15 minutes.